Putting a DevExpress `AIChatControl` into a WinForms project touches several topics: setting up NuGet, changing the project SDK, registering an AI client, placing the control on a form, and streaming. The AI clients named for registration are OpenAI, Azure OpenAI and Ollama. In the Dx Winforms plugin that DevExpress makes for Claude, these topics belong to the skill `devexpress-winforms-ai-chat`.